Async tools in Claude Managed Agents let an agent keep working and respond to messages while its tool calls run. The feature has beta status on each of the three platforms that offer it: the Claude API, Claude Models on Google Cloud (Anthropic managed), and Claude Platform on AWS. It is available on select models, and the list of models depends on the platform.